**Troubleshooting: a deployment budget edit seems to have no effect**

*Product:* Claude Managed Agents scheduled deployments, beta header `managed-agents-2026-04-01`.

**Symptom.** You raised the `budget` on a deployment, yet the session that started this morning still has the old cap.

**Cause.** A deployment does not hold a live limit over its sessions. At fire time the cap is copied onto the new session, which then behaves exactly like any budgeted session. An edit to the deployment takes effect with the next fired session, and sessions already in progress keep the cap they were created with.

**Fix.** Change the running session through its own session update. Leave the deployment edit in place for future firings.

**If the next session's cap also looks wrong,** check the units. The deployment accepts the same object that a session does:

```json
{"type": "limit", "max_list_cost": {"amount": "1500", "currency": "USD"}}
```

The `amount` is a string in cents, so this example caps each scheduled run at $15 and `"500"` would cap it at $5. `USD` is the only currency accepted.

**If you are unsure whether the edit is allowed at all,** it is. The update rules for a deployment budget differ from those for a session budget:

- The field can be supplied on create or on update, so a deployment that began without a budget can gain one.
- An update with `budget: null` clears the cap.
- A cleared cap can be restored by a later update.

Clearing and restoring are changes like any other, so they also apply only from the next fired session.